The owner of a bicycle repair shop has a website, a newsletter, some customer notes and years of sent email. He asks which of these best shows how he really writes.

Anthropic's Small Business plugin answers in `voice-profile.md`, the shared file that stores an owner's writing voice for the skills that draft in their name. It ranks the material for building a profile in order of quality:

1. The owner's sent mail to customers and prospects, 15 to 30 messages. The file says, "Nothing else comes close."
2. Logged CRM emails and notes.
3. The owner's website, newsletter or social posts.
4. Three examples that the owner pastes in and says they were happy with.

For the shop owner, 15 to 30 emails from his sent folder are the best choice. His newsletter and website rank third, behind anything logged in his CRM.